The GitHub repository anthropics/devcontainer-features is a collection of Dev Container Features, a format described at containers.dev/implementors/features/. One of the features it contains installs the Claude Code CLI, the command-line interface for Claude Code. A developer who works in a devcontainer can add that feature to the container's `devcontainer.json` file instead of setting up the CLI by other means.